**Troubleshooting: a web search answer from the Claude API comes back incomplete**

*Symptom.* Your application enabled the `web_search` or `code_execution` tool in a Claude API request. The response lacks a finished answer, or it holds a `server_tool_use` block (the record of a call to a tool that Anthropic runs) with nothing showing what the call returned.

*First check.* Read `stop_reason`. Two values explain most of what you are seeing, and each has its own remedy.

*Case 1: `"pause_turn"`.* Tools that Anthropic executes iterate on the server, and that internal loop is capped. This value appears in place of `"end_turn"` when the model used up the allowed iterations while it still had work to do. To fix it, send the conversation back, making sure the paused response is part of it. The model then resumes where it left off.

*Case 2: `"tool_use"` with a result-less `server_tool_use` block.* Here Claude asked for a server tool and a client tool (one that your own code runs) within a single group of parallel calls. The API returned control to you before running the server tool. Execute the client tool and send back its `tool_result` block. Once your client results arrive, the API runs the waiting server tool.

*A mistake to avoid.* Do not write a `tool_result` for the pending server call. With web search, web fetch and the code sandbox, execution belongs to Anthropic, and your role is to consume the output.

| `stop_reason` | What happened | Your next request contains |
| --- | --- | --- |
| `"pause_turn"` | Server loop hit its cap | The conversation plus the paused response |
| `"tool_use"` | Server and client tools called together | The conversation, the response and the client tool results |